Mei maintains a pet supply store's assistant and has two questions. Her platform discards duplicate writes if it is given a key, so what should the key be? And how will the assistant learn that a shopper entered a verification code on another screen?

The backend guide in Anthropic's Claude Commerce Agents repository (anthropics/commerce-agents) answers both. For a write that the platform deduplicates, Mei derives an idempotency key from the session id and a hash of the cart lines. For a step that the customer completes outside the conversation, such as a payment page or a verification code, her host application queues an app event on the session. The next turn of the conversation reads that event, which is how the outside step becomes known to the agent.